`write:claude_tag` covers the changes that an Enterprise Admin API key can make through the Claude Tag API. Claude Tag is Claude as a Slack teammate, and a Bundle is a named set of access for a channel or workspace. The scope sets up and removes channels, changes settings, attaches and detaches Bundles, and edits a Bundle's instructions, repositories, plugins, credentials, and domains. `read:claude_tag` reads the Slack settings and Bundles, which the write scope alone doesn't do.